**MeisterTask MCP server: standups and weekly reviews**

The MeisterTask MCP server gives an AI assistant access to a user's workspace in the MeisterTask work management platform. According to the MeisterTask listing in the Claude marketplace, an authorized assistant can run daily standups and weekly reviews. It does so by summarizing three categories of work across the user's projects: work that is overdue, work that is due, and work that was recently completed.